The `error_code` field of a `web_search_tool_result_error` object says why the Claude API's web search tool failed. It has six possible values:

* `too_many_requests`: the rate limit was exceeded.
* `invalid_tool_input`: the search query parameter is invalid.
* `max_uses_exceeded`: the maximum number of web search tool uses was exceeded.
* `query_too_long`: the query is over the maximum length.
* `request_too_large`: the search request is too large, typically because of a long domain filter list.
* `unavailable`: an internal error occurred.

These codes arrive in the body of an HTTP 200 response.